**My API key isn't tied to any workspace. Is it useless for `anthropic_beta_agent` in Terraform?**

No. Managed Agents resources on the Claude API need a credential that acts in one workspace, and an unscoped key qualifies once you set `workspace_id` in the provider block. That works from version 0.2.0 of the Anthropic Terraform provider (beta), for a key that isn't an Admin API key.

There are four options in total:

- a plain `ant auth login`
- a Workload Identity Federation profile with the `workspace:developer` scope
- an API key scoped to a workspace
- an unscoped API key plus `workspace_id`

Prefer the login at a terminal and the federation profile in a pipeline. Turn to a key only when neither works, and keep the key itself out of the provider block, since a saved plan would contain it.